Locking telemetry destinations against every write on Claude Platform on AWS takes more than verb wildcards. An AWS IAM policy that denies only `aws-external-anthropic:Create*`, `Update*` or `Delete*` still lets a principal add and remove workspaces on a destination. To block all write routes under `/v1/organizations/telemetry_destinations`, deny these six actions:

```text
CreateAccountTelemetryDestination
UpdateAccountTelemetryDestination
DeleteAccountTelemetryDestination
TestAccountTelemetryDestination
AddTelemetryDestinationWorkspace
RemoveTelemetryDestinationWorkspace
```